**I'm a bit worried. A tool result in my agent's session looks cut off partway through. Is the rest gone for good?**

The rest is still available. When a built-in or MCP (Model Context Protocol) tool in Claude Managed Agents returns more than 100,000 characters, roughly 25,000 tokens, the whole output is saved to a file in the session's sandbox. The agent is handed two things in its place: a truncated preview, which is the cut-off text you noticed, and the path to that file.

To see the full content, the agent can open the path with `read`, the built-in tool in `agent_toolset_20260401` that reads files from the local filesystem. This offloading is automatic and needs no setup.